**`Activity.Current?.Context ?? default` in Claude API header injection (C#)**

`Activity.Current?.Context ?? default` is the expression that selects which trace context travels with a Claude API request sent from C# without the Anthropic SDK. It yields the context of the current `Activity`, the active span, and falls back to `default` when no activity is current. The result is paired with `Baggage.Current` in a `PropagationContext`, and `TraceContextPropagator.Inject` then adds each key and value to the headers of `request`.

```csharp
new TraceContextPropagator().Inject(new PropagationContext(Activity.Current?.Context ?? default, Baggage.Current), request, (carrier, key, value) => carrier.Headers.Add(key, value));
```